# Building a realistic fake of the Claude Tag API for local development

A stub server that always answers politely hides bugs. These behaviors of the Claude Tag API (beta, available to Claude Enterprise organizations only) are worth reproducing in a fake.

**Opaque cursors.** A list response carries a cursor in `next_page`, and the client must return it untouched as `page` (`Page` in C# and Go) with the other query parameters unchanged. Issue random strings, so a client that parses, edits or builds cursors fails early. Answer `400` when `include_inherited`, the parameter that selects stored or inherited values, changes between pages. Send `"next_page": null` on the final response only.

**Sparse channel pages.** Occasionally serve a page below the limit, and once serve an empty one, each with a cursor. The real API can do both for channels, and a client that quits there loses data.

**Made-up `type` values.** Insert an invented string into the `type` of each of these, all of which may gain values at any time: a guest policy, a reply mode, a setting's source, a Bundle target, a credential's authentication and a domain entry's action. A correct client keeps it as a plain string.

**Refusals without rate-limit headers.** Add a mode for an organization that lacks the API, where everything returns `404`, and a mode returning an access error for one that isn't enabled for changes or has a restricted compliance configuration. Leave out the `anthropic-ratelimit-requests-*` headers in both, because such requests never reach the budget check.

**Duplicate Bundles.** Create a new Bundle (a `capp_` resource) on every create request, since no endpoint takes an `Idempotency-Key`. Sometimes store the Bundle and then time out or return a `5xx`. The client should wait briefly and list Bundles before resending.